# Decision guide: cancel the Claude Team plan or remove a member?

An organization that wants to cut back its use of the Claude Team plan has two different actions to consider. Canceling applies to the whole subscription, while removing a member applies to one person. They differ in when access stops and in what happens to billing.

| | Cancel the subscription | Remove a member |
|---|---|---|
| Who is affected | The whole team | The removed person |
| When access to Claude ends | At the end of the current billing cycle | Immediately |
| Billing result | No charge for the next billing cycle | A prorated credit for the current cycle, if the member held an additional seat |

An additional seat is one beyond the five members that a Team plan includes by default.

**Cancel the subscription when the organization is finished with the plan.** The next cycle is not charged, and everyone on the team can keep working in Claude through the last day of the cycle now under way.

**Remove a member when one person should no longer have access.** The removal takes effect right away, so it should not be done while that person still needs Claude for unfinished work.

**Check the seat count before expecting money back from a removal.** The prorated credit is tied to a condition: the removed member must have occupied a seat above the included five.

**Do not remove members as a way of winding down gradually.** If the goal is to stop paying after this cycle while people finish their projects, cancellation does that, whereas each removal cuts off a member at once.